A front-end engineer keeps receiving prototypes whose buttons and form fields resemble the product but use markup her team would never ship. She asks the designer whether the next prototype could be built from the real thing.

Claude Cowork can do that with two connectors, which are links that let Cowork work directly with a team's systems. The Figma connector reads the published components and variables, so the clickable prototype uses the real library. The GitHub connector pulls the design-system package, so the generated markup matches what engineering ships. The designer sets up both under Customize → Connectors in Cowork and keeps control of permissions and access. He then asks Cowork to build the clickable HTML prototype using only components from the design system library.